**Q: My MCP server worked fine yesterday. I updated Claude Code to 2.1.287 and now it won't connect at all. I haven't touched the server. What happened, and do I have to downgrade?**

There is a config fix for this case. Claude Code 2.1.287 (October 1, 2026) added URL prompts from MCP (Model Context Protocol) servers on the 2025-11-25 protocol, which let a server prompt you with a URL, for example to sign in. If a server no longer connects after this update, add the following to that server's MCP config entry:

```json
"bareElicitationCapability": true
```

The setting goes in the entry of the server that stopped connecting.